In a story-writing app for hobby novelists, a Stop button halts Claude's reply partway through. Each press triggers a red "service problem" banner and adds a row to the outage dashboard, although nothing went wrong.

The handler is catching a deliberate cancellation. The Anthropic TypeScript SDK (`@anthropic-ai/sdk`) throws `APIUserAbortError` in two cases: when you abort a request through the `signal` request option, which takes an `AbortSignal`, and when you call `abort()` on a stream from `client.messages.stream()`.

`APIError` is the class family that the SDK uses for failed connections and 4xx or 5xx responses. `APIUserAbortError` comes from neither, yet a check for `APIError` still matches it. An app that treats every `APIError` as an outage therefore counts its own cancellations. The fix is to test for `APIUserAbortError` first, handle it as the writer pressing Stop, and let the remaining `APIError` cases reach the banner.